One shared wrapper in a translation tool sends the same reasoning settings to Claude Sonnet 5 and Claude Mythos Preview, and each model rejects a different request. Both think adaptively when the Messages API `thinking` field is left out, meaning Claude determines whether and how much to think. They differ on the other types:

| `thinking.type` | Claude Sonnet 5 | Claude Mythos Preview |
| --- | --- | --- |
| `"disabled"` | Thinking off | 400 error |
| `"enabled"` | 400 error | Extended thinking |

So the wrapper may send `{"type": "disabled"}` to Claude Sonnet 5 for short strings that need no reasoning, but must not send it to Claude Mythos Preview. Extended thinking, where Claude thinks against the required `budget_tokens`, works only on Mythos Preview in this pair. Since that model accepts `"adaptive"` too, `"adaptive"` is the one to use there. It is also a value that both models accept.